**Clicking the macOS desktop, Dock or a Finder window**

Before Claude can click on the Dock, on the desktop or inside a Finder window on a Mac, Finder has to be approved in the access dialog, just as other apps are. That requirement came with the Claude Code 2.1.243 release on August 25, 2026, and it applies to the computer use feature on macOS.